`contact_center:read:attachment:admin` and `contact_center:read:engagement_recording_status:admin` are two read scopes in the Engagements group of the Zoom Contact Center API. The first is required to get an engagement's attachments, and the second to poll an engagement recording's status. Both are listed in the granular OAuth scopes reference of the Zoom plugin in Anthropic's knowledge-work-plugins repository, apart from the general scope `contact_center:read:engagement:admin`, which is used for an engagement, its events and its survey.